**Upgrading an @claude mention workflow**

Keeping @claude mentions configured the same way after an upgrade to Claude Code Action v1.0 starts from a v0.x step like this:

```yaml
- uses: anthropics/claude-code-action@beta
  with:
    mode: "tag"
    anthropic_api_key: ${{ secrets.ANTHROPIC_API_KEY }}
    custom_instructions: "Follow our coding standards"
    max_turns: "10"
    allowed_tools: "Edit,Read,Write"
```

Delete `mode: "tag"`. The last three inputs turn into the flags `--append-system-prompt "Follow our coding standards"`, `--max-turns 10` and `--allowedTools Edit,Read,Write`. Each flag gets its own line in a multi-line block opened with `claude_args: |`.